"Introduction to Evals," a Claude Academy course, defines an eval as a test on your own cases that gives you a number to decide from. The course's reason for building one is that no published model comparison has seen your prompt. An eval closes that gap because the cases in it are yours, and its result is a number on which you can base a choice of model and prompt.